**The claude.ai plugins page versus Claude Code's managed plugin keys**

*Q: I manage plugins on the plugins page in claude.ai's Organization settings. That's where keys like `enabledPlugins` and `strictKnownMarketplaces` get set for Claude Code too, right?*

That page can't set them. Claude Code's managed plugin keys arrive through managed settings: server-managed settings (JSON at **Organization settings > Claude Code > Managed settings**, which requires an Owner role), an MDM policy, or a `managed-settings.json` file.

The keys also aren't a way to enforce the claude.ai plugin toggles. Whatever your organization or its members turn on in claude.ai reaches the Claude Code CLI as synced plugins, and synced plugins have their own controls. Treat the plugins page and the managed keys as two separate things to configure.